**How can I tell that extensions and local MCP servers are really off on a managed computer running Claude Desktop?**

Quit and reopen Claude Desktop so it applies the device-managed Claude Desktop policy, then check in this order:

1. For `isDesktopExtensionEnabled`, open the **Extensions** page in **Settings** (claude.ai/desktop/settings/desktop/extensions) in a browser on that computer. Claude Desktop shows "Extensions are disabled on this device".
2. After that check passes, test `isLocalDevMcpEnabled` by opening the **Local MCP servers** settings (claude.ai/desktop/settings/desktop/developer) in a browser there. Claude Desktop shows a notice that developer MCP servers are disabled on this device.

Each check shows only that the feature is off, not which setting turned it off. Both keys are `false` in Anthropic's sample for Cowork (local mode) under the HIPAA configuration on Claude Enterprise.